**Turning on faster output in a Slack thread**

Speeding up Claude's output in a thread takes two steps by two possible people. First an Owner permits fast mode for the organization. After that, a user in the Slack thread posts a short command and receives a confirming reply from Claude there:

```text
@Claude !fast
```

This is Claude Tag's `!fast` command (Team and Enterprise plans), and the added speed comes with a higher cost per token.